"This change keeps the cache" is a claim worth testing before a Claude API application depends on it, particularly when it originated on a first-party product surface. What held there may fail for API traffic because the serving path differs. A developer planning to alter effort mid-conversation, for example, should not budget around a product-side observation about cache retention. The check that settles the matter is an API-side probe, which tests the claim with requests sent directly to the Claude API.